Anthropic's "A guide to the anatomy of effective commerce agents" (September 2, 2026) recommends reading memory in three layers. A small fixed set of facts is always in context, such as a shopper's default store and fulfillment preference, or an operator's store and role. Facts relevant to the current request are pre-fetched per turn from the same signals that pre-load a skill, so a shoe search pulls sizes and brand preferences. Everything else sits behind a lookup tool. Since memory is per-user context, all of it goes in the session segment of the request, below the global prompt-cache breakpoint.